**Q: PR Steward commented `PR Steward hasn't started: billing for PR Steward isn't set up`. I've been hunting for a billing form to fill in. What am I supposed to do?**

The fix for this message is a settings change, and it takes an Owner or a Claude Ship admin of your Claude organization. PR Steward, the Claude Code feature for GitHub pull requests, has a **Steward** setting for each repository. Ask the Owner or admin to pick a repository where PR Steward is on and change its **Steward** setting to another option, as long as that option isn't **Off**. The new value doesn't have to stay: they can change the setting back straight away.